The short Operations page is a file produced by the `morning-plant-pulse` skill in Anthropic's Claude for Manufacturing plugin, separate from the dashboard. It is never pasted into the reply. The reply names the file's path and gives its decisions, one line each, above the last line. When code execution is unavailable there is no short page, and the reply says so in one line.